A telescope-booking assistant for an astronomy club has three functions: cloud forecast, moon phase and equipment availability. The developer added a separate "planning" request that asks Claude which function to call, then a second request that makes the call. That doubles the round trips.

The Claude API makes the extra step unnecessary, because thinking works alongside tool use. One request can carry both `thinking` and `tools`, and Claude then reasons about which tool to pick and about what the returned results mean. On Claude Sonnet 5.6 (`claude-sonnet-5-6`), adaptive thinking is always on, and Claude determines when and how much to think; `thinking: {"type": "adaptive", "display": "summarized"}` returns a readable summary.

Two limits apply. The `thinking` blocks of the last assistant message must be passed back during tool use, and manual extended thinking on older models cannot force a tool call.